A grant-finder agent for a nonprofit runs on Claude Managed Agents. Its developer adds a new foundation's site to `allowed_domains` on the agent's `web_search` and `web_fetch` tools, yet the site never appears in search results and its pages won't load.

A second list is the likely cause. By October 20, 2026, Claude Managed Agents applied two layers of domain filtering to both web tools: the organization's restrictions, set on the Claude Console's **Capabilities** page, and the `allowed_domains` or `blocked_domains` list on the agent's own tool. The agent receives only the search results that both layers allow. A `web_fetch` URL must pass both as well, including a URL reached by a redirect.

The developer should ask an organization admin to check the web search and web fetch domain restrictions on **Capabilities**. If the foundation's links redirect to another domain, that destination must pass both lists too.